`screenshot` is an action in the computer toolset of the Claude Messages API, and it takes a screenshot of the screen. Its tool-use block is `ComputerScreenshotToolUseBlock`, and that block's input has the type `ComputerScreenshotInput`. Config overrides for the action are held in `ComputerScreenshotConfig`. The toolset's `scroll` action has an equivalent object for its own overrides, `ComputerScrollConfig`.

```
input: ComputerScreenshotInput
name: "screenshot"
toolset_name: "computer"
```